Alice has just approved a standup bot's access to her Slack account. The bot's developer now holds an access token and a refresh token and wants the agent to use them whenever it talks to Slack's MCP server.

With Claude Managed Agents (beta), he adds an `mcp_oauth` credential to Alice's vault, the collection of her credentials. In the Python SDK, where `vault` is the vault he already created:

```python
credential = client.beta.vaults.credentials.create(
    vault_id=vault.id,
    display_name="Alice's Slack",
    auth={
        "type": "mcp_oauth",
        "mcp_server_url": "https://mcp.slack.com/mcp",
        "access_token": "xoxp-...",
        "expires_at": "2099-12-31T23:59:59Z",
        "refresh": {
            "token_endpoint": "https://slack.com/api/oauth.v2.user.access",
            "client_id": "1234567890.0987654321",
            "scope": "channels:read chat:write",
            "refresh_token": "xoxe-1-...",
            "token_endpoint_auth": {
                "type": "client_secret_post",
                "client_secret": "abc123...",
            },
        },
    },
)
```

The token is injected when the agent connects to the `mcp_server_url`. Because a `refresh` block is present, Anthropic renews the access token on expiry, here sending the client secret in the POST body.